**I don't want `/ship` pushing branches on our developers' behalf. Can I block its pushes centrally?**

Put a deny rule, a permission rule that blocks matching commands, in managed settings. For example:

```
Bash(git push *)
```

Claude Code's `/ship` can normally commit your work, push your branch, and open the pull request as you. With this deny rule, its own pushes stop, and `/ship` leaves the commit and push steps to the developer.

The rule reaches further than the first push: no watch starts either. A watch is the ongoing work in which Claude checks the pull request and pushes fixes for failing checks, conflicts, and comments. A rule that only asks isn't equivalent, since `/ship` can still commit and push without that prompt.